**Worked example: one Team plan member, from first sign-in to departure**

Daniel belongs to a design studio's Claude Team plan. He wants to use a whiteboard app that supports signing in to other apps with Claude, the beta feature that lets a person enter an app with their Claude account.

*Signing in.* Team plan users can sign in on an app's site, so Daniel goes to the whiteboard app's site and signs in there with his Claude account.

*What crosses over.* The whiteboard app receives an ID, along with when Daniel last logged in to Claude and how he did it. This app asks for his name and email address, so it gets those as well. Those two details are sent when an app requests them.

*What stays behind.* Daniel has months of chats in Claude, several projects with uploaded files, and memory. The whiteboard app receives none of these four things from the sign-in.

*Leaving the studio.* Later, Daniel takes another job, and an owner removes him from the studio's Claude organization. The owner might expect this to end his whiteboard access, but removal from a Team or Enterprise organization neither unlinks the apps a user signed in to nor closes the accounts held with them. Daniel's whiteboard account is still open. To finish off-boarding, the studio removes him from the whiteboard app, and it does the same for each other app he signed in to with Claude.